Claude Code's average cost across enterprise deployments is around $13 per developer per active day. Measured monthly, the average is about $150-250 per developer. For 90% of users, costs remain below $30 per active day. These numbers are averages from enterprise deployments, and an individual developer's cost can differ widely depending on model selection, codebase size and usage patterns.